**What experimental `tasks` did in MCP `2025-11-25`**

Experimental `tasks` in the Model Context Protocol `2025-11-25` specification were an alternate execution mode, as SEP-2663 (created 2026-04-27) describes them. The mode covered three kinds of request: tool calls, elicitation, and sampling. The receiver of such a request could return a poll handle rather than block until a final result was ready. SEP-2663 removes this version from the core protocol and replaces it with a redesigned official extension.